**Why does a big tool argument from Claude show up in one late burst when my request is streamed? I haven't set any special options.**

You are seeing standard buffered tool streaming, which is what the Claude API does by default. For each parameter of a tool call, the API collects the value, validates it, and only then sends it on. A long value therefore stays invisible to your client until Claude has written all of it.

This default applies when the tool definition leaves out the optional `eager_input_streaming` field and the request doesn't carry the `fine-grained-tool-streaming-2025-05-14` beta header. Setting the field to `true` on a tool removes the buffering for it, at the cost of losing validation, so partial or invalid JSON becomes possible.